**Old keys that a restore can bring back to life**

Restoring a backup of self-hosted Claude Managed Agents can revive keys that you had already retired. Revocations made after the backup have to be redone. An encryption key rotated since then calls for supplying the server with both keys before it starts. On Docker Compose, a replaced server API key becomes valid again unless the new one is written first into the starting release's `.env` file, under the variable `CMA_SERVER__API_KEY`.